**`409 plugin_name_taken` after resending a create**

Plugins API on Claude Platform: the first create gave a 5xx, and the resend gave `409 plugin_name_taken`. Is the existing plugin safe to use?

**Answer:** Only after two checks. If the response includes `details.plugin_id`, get that plugin and confirm both points:

1. It is yours, meaning that `created_by` is an `api_actor` with your key's `api_key_id`. If the key is shared or its ID is unknown, compare `release_notes` too.
2. Its `created_at` is not earlier than your first attempt. Allow for a difference between your clock and the server's.

When both hold, go on with that plugin. In every other case, such as a missing `details.plugin_id` or an older plugin, follow the `plugin_name_taken` entry under Error responses in the Plugins API guide.